**Q: I'd like my hand-written retry to stay fast after a refusal. When is it OK to leave `speed: "fast"` in the second Claude API request?**

A: Keep `speed` only where you have fast mode on the fallback model. Having fast mode on the model that refused isn't the test, so check the model you are retrying on. If you do have it there, the retry must also include any beta that fast mode needs. If you don't, delete `speed` and the retry runs at standard speed. Platforms differ on the beta: on Claude Models on Google Cloud (Google managed), fast mode doesn't need `fast-mode-2026-02-01`, and you shouldn't send it there.